When a browser or a terminal multiplexer is the program that starts a process, Claude Code has no chance to place a corporate launcher in front of it. Claude in Chrome's native-messaging host falls in this group, since the browser launches it. So does the pane created by the relaunch that follows from using `--worktree` together with `--tmux`, since the multiplexer launches it. An administrator listing which Claude Code processes are wrapped should mark both as outside the launcher named in `CLAUDE_CODE_PROCESS_WRAPPER`.